# Retrieval Evaluation and End-to-End Evaluation Compared

The Retrieval Augmented Generation (RAG) cookbook in Anthropic's claude-cookbooks repository evaluates its system in two ways, both orchestrated by Promptfoo. One evaluation looks at the retrieval system in isolation, and the other looks at end-to-end performance. Each has its own config file and its own test logic.

| | Retrieval evaluation | End-to-end evaluation |
|---|---|---|
| Config file | `promptfooconfig_retrieval.yaml` | `promptfooconfig_end_to_end.yaml` |
| Prompts | No new prompt; `{{query}}` is passed through | 3 prompts, each corresponding to a method |
| Test logic | `eval_retrieval.py` | `eval_end_to_end.py` |

**Where the methods live.** On the retrieval side, the methods are providers. A provider in Promptfoo would ordinarily be a standard LLM, but here Anthropic wrote a custom provider for each retrieval method found in the tutorial notebook `guide.ipynb`. Each one simply receives the `{{query}}`, and no fresh prompt is supplied each time.

On the end-to-end side, the methods are prompts. The config lists three, and they are written as prompt functions, meaning functions that produce the prompt. They are identical to the functions in `guide.ipynb` apart from one change: where the notebook's versions call the Claude API, these just return the prompt. Calling the API and storing the results is left to Promptfoo.

**How results are checked.** The two Python test files hold the cookbook's own logic, one per evaluation. Apart from these, Promptfoo provides a wide array of built-in tests.